**Q: Tool list for the BiggerPockets plugin for Claude?**

The BiggerPockets plugin provides nine tools:

- `brrrr_calculator`
- `flip_calculator`
- `health_check`
- `mortgage_calculator`
- `rehab_estimator_calculator`
- `rental_calculator`
- `search`
- `seventy_percent_rule_calculator`
- `wholesale_calculator`

Seven of the nine are calculators, matching the plugin's deal types: BRRRR, fix-and-flip, mortgage payment, rehab estimate, buy-and-hold rental, the 70% rule, and wholesale. The remaining two are `search` and `health_check`. Content search of BiggerPockets' forum discussions and blog articles is available to all members, whereas the deal calculators require BiggerPockets Pro or an active free Pro trial.